`storage_capacity_reached` is an HTTP 400 error from the Claude API's beta Create Workspace endpoint (`POST /v1/organizations/workspaces`). It means that Anthropic has no room for this External Storage at the moment. The remedy is to contact your Anthropic account team. External Storage is selected in the `inference_data_privacy` field, which requires `efs-2026-10-01` in the `anthropic-beta` header.